**A curl command for deleting a Claude API spend limit**

*Never called this one before. Could someone show me a complete curl request for deleting a spend limit, including where the key goes?*

This request calls the Claude API's beta Delete Spend Limit endpoint:

```bash
curl https://api.anthropic.com/v1/organizations/spend_limits/$SPEND_LIMIT_ID \
    -X DELETE \
    -H 'anthropic-version: 2026-10-21' \
    -H "Authorization: Bearer $ANTHROPIC_API_KEY"
```

Set `SPEND_LIMIT_ID` to the ID of the limit you want removed. The `-X DELETE` flag selects the HTTP method, and the API key travels as a Bearer token in the `Authorization` header. The `anthropic-version` header is optional. On success, the API answers with HTTP 200 and a JSON object whose `type` is `"spend_limit_deleted"`.